**How to run breakdown-to-next-report without a live CMMS connector**

A CMMS is a computerized maintenance management system, and Limble is the worked example in the Claude for Manufacturing plugin. The plugin's breakdown-to-next-report skill treats having no live CMMS connector as the default, and it still runs end to end in that state.

1. **Know what changes.** Step 2 of the chain, where the evidence is read together, takes maintenance history from a scheduled export instead of live tickets. Everything downstream stays the same. The loss is the chain's real-time character: the breakdown is happening now and a nightly export is not, so the tickets nearest the event are the ones that are missing.

2. **Close the gap in one of three ways.** The technician can trigger an on-demand export, paste or upload the work orders for that asset, or simply describe recent work in conversation. All three are cheap, and any single one satisfies step 2.

3. **Read the age of each source.** Claude is instructed to check how fresh export-sourced data is and to state each source's age in the output. Scheduled exports that have silently stopped are the normal failure, and a diagnosis built on stale history or a stale sensor window looks just like a current one.

4. **Carry on without sensors if necessary.** Most machines are not instrumented. With no sensor data or no historian export, the diagnosis proceeds on history, notes, photos and the manual, with a clear statement that sensor evidence was unavailable.

5. **Look for the documents in the reply.** Each one is to be printed there in full. A Word or Excel copy may be saved too (never `.txt`), but a file cannot replace the reply, because a document only on disk has not been seen or checked.